Sofia manages a small animation team and has a spreadsheet showing, for each stage of a recent project, how an AI tool changed the costs. She is tempted to report only the hours saved. The Production Lens Audit, an exercise in Claude Academy's AI Fluency for Creative Work course, asks for a fuller conclusion. The audit examines one real project and one AI tool, naming each stage's Time, Effort and Resources and mapping what the tool lowers, raises, shifts and introduces. It ends with an honest decision: are the new and shifted costs smaller or larger than the savings? Sofia therefore sets the costs that appeared or moved beside the ones that dropped, and states which side is bigger for this project.